**Q: Enterprise admin here. I flipped on "Run Cowork in the cloud" and figured that was it, but nobody has cloud sessions yet. What did I miss?**

Probably the second step. On Enterprise plans, "Run Cowork in the cloud" (in **Organization settings > Cowork**) is off by default, and enabling cloud sessions for Claude Cowork takes two actions. An owner turns the toggle on, then grants the Cowork in the cloud capability to a group with custom roles.

One exception overrides both steps. If the HIPAA configuration is applied to Claude Code (local mode) and Cowork (local mode), Cowork in the cloud isn't available, and no setting turns it on.